Someone who reads their usage summary on a phone and wants a copy of it should open Claude in a web browser or in Claude Desktop. Those are the two places where you can export your Claude data, and saved monthly recaps come with that export, apart from deleted ones and some that the app has hidden. The monthly recap is a feature of Free, Pro, Max, and Ultra plans and isn't available on Team or Enterprise plans.